**Simplest way to stop someone from switching to a particular model in Claude Code?**

Register a PreModelSwitch hook, which needs Claude Code v2.1.251 or later and runs before a model switch that a user or client requested. Such a hook has three possible outcomes: cancel the switch, ask the user to confirm, or let it go ahead. To cancel, either exit with code 2 or return JSON with a top-level block decision:

```json
{ "decision": "block" }
```

Check `to_model` in the hook input before blocking, because Claude Code runs every PreModelSwitch hook regardless of matcher when it can't work out the target's canonical name. Switches Claude Code makes on its own, such as an automatic model fallback, never reach this hook.